Can the identity credential from install day be reused when it is time to rotate the tunnel token? For programmatic-access Docker Compose deployments of Claude Platform MCP tunnels (research preview), it cannot, as it has expired in the meantime. The setup component signs in with Workload Identity Federation, an arrangement that leaves no API token to revoke but does call for a current OIDC JWT at rotation. The Workload Identity Federation provider guide for your environment describes how to mint one, and the result goes into the `ANTHROPIC_IDENTITY_TOKEN` environment variable.